Page cursors on the Claude Compliance API local session messages endpoint (transcripts of sessions on users' machines, Claude Enterprise organizations only) are bound to the session and sort order they were issued under. A cursor issued for a different session or `order` returns 400 as an invalid cursor. A walk, meaning one pass through a transcript's pages, has cursors that expire 24 hours after its first page. An expired cursor returns 400 Bad Request telling you to restart without the `page` parameter, and the restarted walk reflects the current retention boundary.